# Budget Pause or Interrupt: How the Events Differ

A workflow run in Claude Managed Agents (beta) is the server's background execution of a program that an agent wrote to run many agents. It is running, idle (paused) or ended. The session's budget and an interrupt can each pause a run, and the event stream reports the two unevenly.

| Question | At the budget | After an interrupt |
| --- | --- | --- |
| Does the pause send `workflow_run.status_idle`? | Yes | It might not |
| Does the resume send `workflow_run.status_running`? | Yes, each time | It might not |
| Does the agent get its turn to read how the run ended? | Yes, but later | It might not; send a `user.message` or read `result` yourself |

Several consequences follow for a client.

The cause of a pause can't be read from `workflow_run.status_idle`, which never states one. Silence is also weak evidence, since an interrupted run can be paused with no event to show it.

The two causes can stack. Raising or removing the budget restarts a run that the budget paused, unless an interrupt paused that run too.

A run doesn't have to run before it pauses. If the agent starts it after the budget is reached, it begins idle and might get `workflow_run.status_idle` ahead of any `workflow_run.status_running`. In general, `status_running` marks the moment work begins, which can be a while after `workflow_run.created`.

Whatever paused it, the run's final `workflow_run.*` event is `workflow_run.status_ended`, which carries `result`. The agent's follow-up turn is also delayed while the primary thread waits on your client, although async tools let the agent read the outcome during such a wait. Once a session is archived or terminated, no such turn takes place.